**How to set up a team's group in Claude Enterprise with Python**

This procedure creates a group in a Claude Enterprise (claude.ai) organization through the Admin API and fills it with people. Use an Enterprise Admin API key that carries `write:rbac_groups`, the scope for both creating groups and adding members.

**1. Create the group.** Call `client.beta.organization.rbac_groups.create` in the Python SDK, which sends `POST /v1/organizations/rbac_groups`. Pick a name between 1 and 255 characters long. The group arrives empty, with no members and no roles.

**2. Add colleagues who already belong to the enterprise.** `POST /v1/organizations/rbac_groups/{rbac_group_id}/members` takes a `user_id` and answers with an `rbac_group_member` object.

```python
client = anthropic.Anthropic()

group = client.beta.organization.rbac_groups.create(name="Engineering")

member = client.beta.organization.rbac_groups.members.add(
    group.id, user_id="user_01AbCdEfGhIjKlMnOpQrSt"
)
print(member.user_id, member.email)
```

A 404 here means the user is not a member of any of the enterprise's organizations. A 400 means the person is in the group already, or the target is a `scim` group, one provisioned by your identity provider, which manages its membership.

**3. Invite people who have not joined.** The add-member call cannot be used for them. List the group in `rbac_group_ids` on `POST /v1/organizations/invites`, and it is assigned when the invite is accepted.

```python
invite = client.organization.invites.create(
    email="newhire@example.com",
    role="managed",
    rbac_group_ids=[group.id],
)
```

This invite needs `write:members` as well as `write:rbac_groups`. Organizations whose identity provider provisions users automatically (JIT or SCIM) cannot create invites through the API.